One policy requires a date on every claim status, while another forbids stating a payment date as a commitment. In a worked example about an insurer's claims portal, the first rule comes from the portal-ux skill and the second from the brand-voice skill. Claude writes that both cannot be satisfied as written, suggests "Estimated date" as the label, and names compliance as owner. The prompt had asked for contradicting policies to be described, and the result is an area of concern in the sample spec.md from Claude Academy's AI-native SDLC playbook.